**`Retain` storage classes and upgrades: two volume caveats**

`Retain`, as the reclaim policy of the storage class used by self-hosted Claude Managed Agents on Kubernetes, keeps a session volume's disk and its files through any deletion, including an uninstall. A separate caveat concerns upgrades. Certain earlier releases keep the volumes of deleted sessions, and upgrading from one of them deletes those volumes permanently. Copy out whatever files are still needed before starting such an upgrade.